**How do I set one permission rule for all the agent's tools but tweak individual ones?**

I'm configuring a Claude Managed Agents agent from C#. I'd like a default policy across the toolset and then separate settings for a particular tool. Which type handles that?

**Answer:** The agent toolset type in the Anthropic C# SDK is `BetaManagedAgentsAgentToolset20260401Params`, and it has a property for each level. `DefaultConfig` sets the toolset's default permission policy, while `Configs` is a list of per-tool settings:

```csharp
var toolset = new BetaManagedAgentsAgentToolset20260401Params
{
    DefaultConfig = new() { PermissionPolicy = new BetaManagedAgentsAutoPolicy() },
    Configs =
    [
        new BetaManagedAgentsWebFetchToolConfigParams { Enabled = false },
    ],
};
```

This example applies the `auto` policy by default and disables web fetch. Pass the result as `Tools = [toolset]` to `client.Beta.Agents.Create`, which is part of the Managed Agents beta.